Jonas wanted his email tool to read top to bottom: start the work, ask the user something, continue. Because the answer could reach a different server, he ended up hand-writing code inside the tool to save and reload its progress from a shared database.

His experience matches a drawback recorded in SEP-2322, the Model Context Protocol (MCP) proposal on Multi Round-Trip Requests, created 2026-02-03. The shared-storage approach requires special behavior in the tool implementation to integrate with the persistent storage layer. At that time the MCP SDKs had no special hooks for this kind of integration, which made in-line code via the SDKs very hard to write.

The proposal's answer for ephemeral tools, which keep no server-side state, is a design with no storage layer. The SEP is Final and a historical record; the current MCP specification is authoritative.